# Code review: a router that switches Claude models mid-conversation

These comments concern a router on the Claude API that chooses a model per request, mixing Claude Opus 4.7, Claude Opus 5.5 and another provider's model. Opus 5.5 has preserved thinking, so its thinking blocks are subject to the prefix check: `system`, `tools` and earlier messages must be unchanged.

**1. System messages are deleted from storage.** The router strips `role: "system"` messages because Opus 4.7 rejects them with a 400 error, but it deletes them from the saved history. Filter them only while building the Opus 4.7 request, and fold the needed instructions or tool changes into that request's top-level system prompt and tools. The same applies to any model outside the select set that accepts such messages.

**2. The Opus 4.7 prompt leaks into later requests.** After returning to a model that accepts system messages, the request must carry the full saved history plus the original system prompt and tools, or it risks a prefix check failure and a 400 error. The detour itself is harmless on the Claude API, where models without preserved thinking and their blocks are skipped by the check.

**3. One thinking setting is shared by all models.** The router always sends `thinking: {"type": "enabled"}`, which Opus 5.5 and the other models with preserved thinking refuse with a 400 error. Switch the type to `"adaptive"` or drop the field for the same effect. Should `"disabled"` or `"between_tools"` appear later, verify each against what the target model accepts.

**4. The other provider's output needs a defined place.** Append it as the last turn, expressed as `text` and `tool_use` content. Claude's earlier thinking remains valid.